# Troubleshooting: a Claude Haiku 5.5 conversation loses its earlier reasoning

**Symptom.** A stored conversation is sent to the Messages API with its thinking blocks (the content blocks that hold the model's reasoning). No error comes back, yet the reasoning from earlier Claude Haiku 5.5 turns is not carried forward.

**Check 1: Which account sent the request?** Compare it with the account that originally generated the conversation. Thinking blocks from Claude Haiku 5.5 are usable only by their producing account or by one linked to it. From a different account, the API discards them ahead of the model and lets the request complete. A typical case is a service that keeps one conversation store for several customers and replays a conversation through a different account than the one that created it. The remedy is to send every conversation back through its producing account.

**Check 2: Which model received the request?** A router or fallback may have sent the turn to Claude Haiku 4.5. That model cannot read Claude Haiku 5.5's thinking blocks, so the API strips them from the request silently. This is expected behavior for that direction of switch.

**Check 3: Did anything earlier in the request change?** A Claude Haiku 5.5 thinking block is subject to a prefix check: the `system` prompt, `tools`, and messages ahead of it must be the same as before. Failing this check does not always raise a 400 error, so a successful status is no proof that the check passed. Code should be prepared for the case that errors and for the case that doesn't.